At a nonprofit, the job of running Claude may fall to an IT lead, to Security, or to a staff member who happened to end up with the admin login. Anthropic made an on-demand webinar for whichever of these people does that job. It is framed as a working session and is titled "Claude IT Setup for Nonprofits".